Log everything, time only one call: the Anthropic Python SDK supports this split between client-wide and per-request middleware (functions that run before a request is sent and after the response arrives). In the code below, `logging_middleware` and `timing_middleware` are developer-written functions that log and time requests. The first call is only logged. The second is logged and timed, because it goes through `with_middleware()`. That method returns a client copy with the same HTTP client as the original, so don't close the copy.

```python
client = Anthropic(middleware=[logging_middleware])

# Logging only
plain = client.messages.create(
    model="claude-opus-5-6",
    max_tokens=1024,
    messages=[{"role": "user", "content": "Hello, Claude"}],
)

# Logging and timing
message = client.with_middleware(timing_middleware).messages.create(
    model="claude-opus-5-6",
    max_tokens=1024,
    messages=[{"role": "user", "content": "Hello, Claude"}],
)
```